The Rill plugin in the Claude marketplace does more than supply skills: it also connects to a local Rill Developer server via MCP (the Model Context Protocol). Through that connection it gets live project status, runs SQL queries and performs data profiling. The MCP integration has a prerequisite, which is a Rill Developer server running on localhost:9009.